**Do I need to paste my code into the chat for Claude Code to know what I'm looking at in VS Code?**

For the code in front of you, selecting it is enough. By default, Claude in the Claude Code VS Code extension sees two things without any extra step: which file you have open, and the text you select. You can highlight a function in the editor, ask "what does this do?" in the chat panel, and the selected text goes along with your question. This is default behavior, and the extension has settings to turn off each part. Other context, such as additional files or attachments, is something you can add to the prompt yourself.